The reasoning text in a recipe-scaling app looked short, so its developer modeled it as one string and estimated cost from its length. The Claude API then reported more:

```json
{
  "usage": {
    "input_tokens": 64,
    "output_tokens": 505,
    "output_tokens_details": {
      "thinking_tokens": 163
    }
  }
}
```

The blocks that carry Claude's thinking in a response have summaries and signatures, so a single string doesn't describe them. The app's data model needs room for both.

The summary also explains the mismatch. `usage.output_tokens` is the billed number and includes the full thinking, so it doesn't match the visible text. `thinking_tokens` is the share spent on thinking, here 163 of 505. Writing the summary has no charge, and a block that stays in the context on later turns counts as input at the full thinking's length.